**Q: As a principal investigator, am I right that the second compliance statement in the NIH/FDA protocol template allows a deviation without prior sign-off only when participants face an immediate hazard?**

Yes, that is the one exception it states. In the second example statement of the template, which comes with Anthropic's clinical-trial-protocol skill, the Principal Investigator assures that no protocol deviation or change takes place without prior agreement from the Investigational New Drug (IND) or Investigational Device Exemption (IDE) sponsor and the funding agency, plus documented Institutional Review Board (IRB) approval, "except where necessary to eliminate an immediate hazard(s) to the trial participants." This statement cites International Conference on Harmonisation Good Clinical Practice, the applicable US Code of Federal Regulations, and the Terms and Conditions of Award of the funding NIH Institute or Center.